A help desk technician knows that an integration needs manual setup and wants to tell the owner what to prepare.

In the beta Connectors API on the Claude Platform, the `connector_requires_setup` error comes with `BetaConnectorRequiresSetupErrorDetails`, whose `setup` field names the input the connector needs:

- `url_choice` is a choice of URL.
- `organization_url` is an organization-specific URL.
- `oauth_client` is the organization's own OAuth client.
- `install_settings` is a choice of sign-in method or other install settings.
- `publisher_confirmation` is an owner's confirmation of its unverified publisher.
- `owner_account` is a signed-in owner's account.

Values may be added, so the technician could meet one that is not among these six. Any value, familiar or not, means that an owner must enable the connector in claude.ai.